**Q: New to this. My app trims text and sometimes turns a plain string message into a text block before resending history to the Claude API. Will that wreck preserved thinking?**

Those particular changes are safe. On models with preserved thinking, such as Claude Haiku 5.5 and Claude Fable 5.1, the API checks that the conversation before each replayed thinking block is unchanged. It treats string content and a single text block as equivalent, it ignores whitespace at the start and end of a text block, and it ignores text blocks containing only whitespace. Whitespace inside the text is different: altering it counts as an edit. If your cleanup collapses double spaces between words or removes blank lines between paragraphs, the thinking blocks after that point are invalidated.